# Reference card: the reply to a skipped browser call

**Scope:** the beta browser toolset in the Anthropic TypeScript and Python SDKs. A *skipped call* is a `tool_use` block that was not run because an earlier call in the same turn failed.

| Field | Value |
| --- | --- |
| `type` | `"tool_result"` |
| `tool_use_id` | The skipped call's `id` |
| `toolset_name` | Copied from the skipped call |
| `content` | `Not executed: an earlier action in this turn failed.` |
| `is_error` | True |

The `content` string must match character for character. An agent that uses the SDK tool runner gets this block built for it, and a hand-written loop has to produce the same thing.

In TypeScript, with `browser` as the driver that operates the browser and `calls` as the turn's `tool_use` blocks for it:

```typescript
const NOT_EXECUTED = "Not executed: an earlier action in this turn failed.";
const results: Anthropic.Beta.BetaToolResultBlockParam[] = [];
let failed = false;
for (const call of calls) {
  if (failed) {
    results.push({
      type: "tool_result",
      tool_use_id: call.id,
      toolset_name: call.toolset_name,
      content: NOT_EXECUTED,
      is_error: true
    });
    continue;
  }
  const result = await browser.toolResult(call);
  failed = result.is_error === true;
  results.push(result);
}
```

**What triggers skipping.** Each `toolResult` is awaited before the next call is considered, and the first result with `is_error === true` switches the loop into skipping. Python's counterpart, `browser.tool_result(call)`, is called without `await`.

**Types.** TypeScript holds results in `Anthropic.Beta.BetaToolResultBlockParam[]` and history in `Anthropic.Beta.BetaMessageParam[]`, and the guard `(block): block is Anthropic.Beta.BetaToolUseBlock` narrows `calls` during filtering. Python takes `BetaToolResultBlockParam` and `BetaMessageParam` from `anthropic.types.beta`.